Months ago, an outside contractor set up a firewall-rule analyzer for a logistics company and connected the account to the contractor's own Anthropic organization. Now the company's owner opens a new link from the vendor, and Anthropic's Verification Portal answers **This partner profile is already linked to a different organization**.

The analyzer runs on Claude Platform, where a user profile identifies one end customer's traffic. A user profile links to one Anthropic organization, so the portal refuses the second link.

The fix has two steps, in this order:

1. An admin or owner of the organization that currently holds the link, here the contractor's, unlinks the profile under **Linked accounts** in the portal.
2. The vendor creates a new enrollment link for the user profile and sends it to the logistics company, where an admin or owner opens it.